The **HIPAA compliance** card in the Claude Console is where self-serve HIPAA readiness for the Claude API is enabled. It sits on the Data privacy page at `platform.claude.com/data-controls/privacy`, and organization admins with the HIPAA management permission can see it. Should that address open a different page, the card is on the page that opens. When the page has a dropdown menu at the top and no card is visible, select **Organization** from the menu.